**Q: I figured anything inside my cluster has a private IP, so MCP tunnel routes to Kubernetes Services need no extra config. True on managed clusters?**

Not on all of them. Some managed Kubernetes distributions allocate the Service CIDR, the address range given to Services, outside the standard private ranges. That matters for upstream IP validation in MCP tunnels (research preview on Claude Platform).

If your cluster is one of those and your `gateway.config.routes` entries target in-cluster Services, add `gateway.config.upstream.allowed_ips` to the `values.yaml` you pass to the Anthropic Helm chart. The `upstream` key sits under `gateway.config`, next to `routes`. Look up your cluster's Service CIDR before installing so you know whether the setting applies to you.